**Q: I review a lot of client spend, and I'd love something that flags the odd items for me. I heard NumbersGame Ramp has a check like that. What does it look for?**

The NumbersGame Ramp plugin, which lets accounting firms read clients' Ramp data in Claude, offers what its listing calls a problem sweep. You can prompt it by asking Claude "What looks wrong?" The sweep looks for:

- possible duplicates
- personal spend
- unusual amounts
- missing receipts or memos
- overdue bills
- unapplied vendor credits
- stuck reimbursements

Note that duplicates are described as "possible" ones. The plugin is read-only, so it won't apply a vendor credit, pay an overdue bill or otherwise change anything in Ramp.